After correcting a bad export, an operations analyst has to run this morning's numbers a second time. She worries that the dashboard trend will now show the same day twice.

Claude for Manufacturing (anthropics/claude-plugins-official) has a rule for this. Most of its contracts in `shared/contracts/` define a handoff from one skill to another, but some are stored records instead. Their consumer is a live dashboard, rebuilt by a later run from the rows that earlier runs wrote, as described in `shared/live-dashboard.md`. Stored records follow the same rules as every other contract, plus one more: every write is keyed, so a re-run overwrites its own row and never adds a second. Under that rule her repeat run replaces the earlier row for that key.